"A method of pricing widgets more efficiently" is a pure business method with no technical implementation, and that pattern raises a US § 101 eligibility concern. So does a standalone mathematical algorithm, pseudocode or not; scheduling, pairing, matching or reviewing people's activity with no technical improvement; and a claim that simply performs a known thing on a computer while leaving the computer unimproved. Each of these earns a red flag (🔴) in Screen 3 of invention-intake, a first-pass disclosure screen in the ip-legal plugin of Anthropic's claude-for-legal repository.